The Ory Agent Plugin is Ory's plugin for Claude Code, listed in the Claude plugin marketplace at claude.com/marketplace/plugins/ory-agent-plugin. Its listing describes three things that it provides: scaffolding skills, a local Ory instance, and authentication, authorization, and audit for every tool call. The plugin bundles an MCP server, six skills, three slash commands and six hooks that run at points in a Claude Code session.